Early, late, or never as an event: those are the ways a reply can turn out when a client writes to an agent with open scripts. In Claude Managed Agents with async tools (beta), an early reply comes before the scripts end. A late one happens when the agent reads the text afterward or when the reply comes only once a script produces output. The missing case arises when the agent begins a script or a wait in that same response, so an `agent.message` event might not follow the `user.message` that the client sent.